**Q: A cost lever we considered isn't available on the platform where we run Claude. Can I just leave it out of the write-up?**

Keep it in, under the skipped levers. A Claude API cost-optimization report has a "Levers skipped" section that records each lever you passed over and why, and it explicitly includes any dropped for platform availability.

The aim is to stop the next person from reopening a settled decision. Other reasons belong there too. For example, you might skip tool search with `defer_loading` because your schemas total under roughly 10K tokens, where the search step is overhead, or skip the Batch API because a user is waiting on each response.